Financial analysts spend hours gathering metrics from multiple sources, repeating one valuation methodology and formatting results to compliance standards, a job Anthropic calls "repetitive, error-prone." Anthropic's December 2025 article "Extending Claude's capabilities with skills and MCP servers" presents it as well suited to pairing skills, which hold workflow logic for Claude, with Model Context Protocol (MCP) connections, which give Claude access to tools. The job is comparable company analysis, a standard valuation method covered in the pre-built skills Anthropic released for common financial workflows.